A funeral home's scheduling agent needs its tools to run on an office server, and the one developer on staff has started sketching a loop that checks for jobs, prepares each one, and executes tool calls. Most of that sketch is unnecessary. In Claude Managed Agents, a beta on the Claude API and Claude Platform on AWS, a `self_hosted` environment is served by a worker, and the Python, TypeScript, and Go SDKs each include three helpers for that job, differing in how much control they leave to you. For most cases the right one is `EnvironmentWorker`. It polls, performs setup, and runs tools from start to finish, and it manages the session's `AgentToolContext` and toolset automatically. The other two helpers, the work poller and the session tool runner, each cover a narrower part of the job.